**Q: Is there a way to shop for cloud software on AWS without leaving Claude?**

Yes. The Claude marketplace on claude.com lists a plugin called AWS Marketplace, and its tagline is "Discover, evaluate, and buy solutions for the cloud." The plugin gives you access to AWS Marketplace directly from Claude, and its listing names three stages that it covers: discovering cloud solutions, evaluating them, and procuring them. The listing page for the plugin includes an "Add to Claude" link.